Priya runs developer tooling at a logistics company. Forty engineers use Claude Code through Amazon Bedrock, each with cloud credentials of their own, and she wants them to sign in with the company login instead.

The Claude apps gateway fits. It is a self-hosted service between Claude Code clients and the model provider: it holds the upstream credential while developers authenticate through the corporate identity provider (IdP). The quickstart's minimal path has five parts:

1. Register an OAuth client in the IdP.
2. Provision a PostgreSQL database.
3. Write `gateway.yaml`.
4. Run the gateway alongside Postgres with Docker Compose.
5. Verify sign-in end to end.

That path uses an Amazon Bedrock upstream, meaning Bedrock is the provider that receives the inference requests. If Priya's company used Microsoft Foundry or Google Cloud instead, she would swap the `upstreams` block in `gateway.yaml`.